Knowing which users belong to which meetings can come from two places, according to the bot-authentication reference in the partner-built Zoom plugin (anthropics/knowledge-work-plugins). An app can parse meeting invites from Google Calendar or Outlook through a calendar integration, or it can call `GET /users/{userId}/meetings` in the Zoom Meetings API. Mapping users to meetings is mandatory for a Zoom Meeting SDK app that relies on On-Behalf-Of (OBF) tokens, and the reference calls this step OBF token mapping.